**Q: I subscribed to Claude Max inside the phone app. I figured billing was the same everywhere, so I'd just manage it on claude.ai. Is that wrong?**

For a plan bought in a mobile app, yes. A Pro, Max, or Ultra plan purchased through Claude for iOS has its subscription and payment handled directly on your iOS device. One purchased through Claude for Android has them handled directly on your Android device. That is why cancellation follows the platform you signed up on. In either app, open the side menu, tap the gear or your initials at the bottom, and tap "Billing." From there, iOS shows "Manage subscription" and Android shows "Manage subscriptions."